**Handing a risky transaction to a person**

Some cases in the Claude Cookbook's fraud review example (Claude Managed Agents with MongoDB Atlas) are meant to end with a human's verdict: those with medium confidence, high value, signs of structuring, or links to a fraud ring. For these the agent has a tool that passes along the `transaction_id`, a `recommended_decision` of `approve` or `reject`, and a `reason`, optionally with a numeric `confidence`. In the Python tool definition the mandatory inputs are:

```python
"required": ["transaction_id", "recommended_decision", "reason"],
```

A human reviewer then makes the final decision. This custom tool is called `escalate`.